Two images, `tunnel-client` and `tunnel-gateway`, make up the current release of MCP tunnels for Claude Enterprise. `tunnel-gateway` is the proxy, and `tunnel-client` is the tunnel client image. Anthropic's release workflow signs both of them along with the Helm chart, and those signatures should be checked before each install or upgrade because Helm, Argo CD, and Docker don't check them. The research preview's Helm chart, chart 2, differs here: it includes nothing that corresponds to `tunnel-client`.